The steepest discount for rereading stored prompt content on the Claude API brings the price down to one fortieth of base input, a 0.025x multiplier. On an $8 base that is $0.20 per million tokens, the rate for Claude Fable 5.2 and Mythos 5.2. On a $10 base it is $0.25, the rate for Claude Fable 5.1 and Mythos 5.1. Other models have higher multipliers, up to 0.1x, so the price of a prompt cache read must be looked up for the model in use.